An event planner, Aiko, organizes her Cloze account around jobs as much as around clients. A colleague has shown her the tools for working with people from Claude, and she asks whether her jobs get comparable coverage.

Judging by the names on the Cloze MCP listing in the Claude Marketplace, they do. The Cloze MCP Server has seven project tools, which mirror its seven person tools:

```
project_add
project_change
project_count
project_find
project_find_steps
project_tags
project_views
```

Each name has the same ending as a person tool. For example, `project_add` pairs with `person_add`, `project_count` with `person_count`, and `project_find_steps` with `person_find_steps`. Aiko can therefore derive any project tool's name by replacing the `person_` prefix with `project_`. The two groups together account for 14 of the server's 20 tools.